**Q: We haven't migrated and still call `computer_20251124`. Which overhead figures apply to us? Everything I find mentions 4,500 tokens.**

The 4,500 figure belongs to the newer `computer_toolset_20260801`, not to your version. For the earlier Claude computer use tool versions, `computer_20251124` and `computer_20250124`, the overhead has two parts:

- 466–499 tokens added to the system prompt
- About 735 input tokens for each tool definition, a number measured with `computer_20250124`

With one such definition, that sums to roughly 1,200 tokens before screenshots and other tool results. Keep the two sets of numbers apart when you migrate: the 466–499 and 735 figures don't apply to `computer_toolset_20260801`, whose default members add about 4,500 input tokens, covering member definitions and the tool use system prompt.